The MotherDuck listing in the Claude marketplace compares the AI assistant to a data analyst. With the integration connected to a MotherDuck data warehouse, the listing says, the assistant answers the user's questions by exploring, validating, analyzing and visualizing data. It describes this work as iterative.